# Before and after: repairing a workspace provisioning policy on Claude Platform on AWS

An engineer wants a CI/CD role to create and manage workspaces on Claude Platform on AWS without being able to run inference. The first draft chooses the right AWS IAM actions and the wrong resource.

## Before

```json
{
  "Effect": "Allow",
  "Action": [
    "aws-external-anthropic:CreateWorkspace",
    "aws-external-anthropic:ListWorkspaces"
  ],
  "Resource": "arn:aws:aws-external-anthropic:us-west-2:123456789012:workspace/wrkspc_01AbCdEf23GhIj"
}
```

The `Resource` value in this statement is a workspace ARN, the identifier of a single workspace. `CreateWorkspace` and `ListWorkspaces` are account-scoped operations, and specifying a workspace ARN on them has no effect. The statement looks tightly limited, yet it does not give the pipeline the ability to create or enumerate workspaces.

## After

```json
{
  "Version": "2012-10-17",
  "Statement": [
    {
      "Effect": "Allow",
      "Action": [
        "aws-external-anthropic:CreateWorkspace",
        "aws-external-anthropic:GetWorkspace",
        "aws-external-anthropic:ListWorkspaces",
        "aws-external-anthropic:UpdateWorkspace",
        "aws-external-anthropic:ArchiveWorkspace"
      ],
      "Resource": "*"
    }
  ]
}
```

## What changed

First, the ARN became `"*"`, which is the resource that the two account-scoped actions require. Second, the action list grew to the full provisioning set, adding `GetWorkspace`, `UpdateWorkspace` and `ArchiveWorkspace` so that the role can also read, modify and archive workspaces.

The wildcard widens the resources that the statement covers, but it adds no actions. Model calls on Claude Platform on AWS are authorized by actions such as `CreateInference` and `CreateBatchInference`, and neither appears in the list. The restriction on inference therefore comes from the `Action` array: five workspace actions are allowed, and the policy contains no inference permission.